**Append-only history: the three practices for Claude Fable 5.2**

Append-only history is a Messages API pattern in which nothing already sent gets rewritten. Claude Fable 5.2 needs it from code that builds `messages` itself, because each thinking block is valid only against what preceded it. The pattern has three parts:

- Fix `system` and `tools` when the session starts.
- Trim context on the server, with compaction or context editing.
- Send mid-session changes as `role: "system"` messages, on platforms that offer mid-conversation system messages.